A hospital pharmacist is asked why some drugs given to outpatients show up as their own line on a claim. She also wants to know where a coder would find them, since the physician's note often skips the details.

The procedure-coding skill in Anthropic's anthropics/healthcare repository states that certain injectable drugs given during a hospital outpatient encounter carry their own pass-through code. It is a C-code in HCPCS Level II, the code set made of one letter and four digits for items CPT does not cover. This applies to certain drugs, not to every drug administered.

To find them, the skill tells Claude to scan the medication-administration record or the nursing notes for IV-push or infusion drugs given during the stay, and then to match each one by drug name. Its output step separately bars J#### and Q#### codes.